**I'm new to this and about to try the Hello World Zoom App from the Zoom plugin for Claude. What settings do I have to fill in before the server will work?**

You fill in a `.env` file with four variables. The example, from the partner-built Zoom plugin in the anthropics/knowledge-work-plugins repository, gives this template:

```ini
ZOOM_APP_CLIENT_ID=your_client_id
ZOOM_APP_CLIENT_SECRET=your_client_secret
ZOOM_APP_REDIRECT_URI=https://xxxxx.ngrok.io/auth
SESSION_SECRET=generate_a_random_string_here
```

`ZOOM_APP_CLIENT_ID` and `ZOOM_APP_CLIENT_SECRET` come from the App Credentials of your app in Zoom Marketplace. `ZOOM_APP_REDIRECT_URI` is your ngrok HTTPS URL with `/auth` on the end, which is the route that receives Zoom's OAuth callback. `SESSION_SECRET` is a random string that you generate yourself, and the server passes it to cookie-session as its key.